Switching every MCP server on or off from the Claude Code terminal takes the word `all`, starting with version 2.1.335. Leaving out the server name opens the MCP screen instead. The change applies to both commands of the pair, so `/mcp enable` alone and `/mcp disable` alone each bring up that screen.